**Q: How did the Claude Code team spot risky changes as its PR volume grew, and can other teams do something similar?**

As described in "Our PRs doubled every 45 days. Here's how code review kept up," the Claude Code team used a classifier to identify risky changes, based on the team's description of the product and risks. Anthropic's December 17, 2026 article "The path to an AI-native SDLC" notes that you can use Claude Approvals for this job, and that it was in beta at the time. The team also made design choices to contain risk. One was starting to reduce the Claude Code CLI's startup path in order to isolate risk in smaller components.